**Q: Two groups' averages, two conversion rates, or the same accounts before and after: which test for each?**

The statistical-analysis skill in Anthropic's Data Analyst plugin recommends a different test for each case. To compare two group means, it lists the independent t-test, on the condition that the data is normal and there are two groups. To compare two group proportions, which covers conversion rates and other binary outcomes, it lists the z-test for proportions. For paired measurements, meaning before/after readings on the same entities, it lists the paired t-test. For two groups with non-normal data, the skill names the Mann-Whitney U test instead.